**Claude for Legal in Claude Cowork and in Claude Code: a comparison**

The plugins in Anthropic's Claude for Legal can be installed in Claude Cowork, the desktop app, or in Claude Code, which runs in a terminal. The QUICKSTART.md of the anthropics/claude-for-legal repository, billed as a 60-second guide, covers both. It lists the contents as 12 practice-area plugins, 5 managed-agent cookbooks and 16+ connectors, and points to README.md for the full reference.

**Getting started**

For Cowork, a user installs Claude Desktop from claude.com/download, gets access to Claude Cowork, and then follows the instructions in a video linked from QUICKSTART.md.

For Claude Code, the instructions are written out, and the first command adds the marketplace. The user types `/plugin marketplace add `, keeping the trailing space, and drags the unzipped `claude-for-legal` folder onto the terminal window so that the path is filled in. Pressing Enter finishes the step. The path can instead be typed in full:

```
/plugin marketplace add /Users/you/Desktop/claude-for-legal
```

**Connecting a research tool**

Both environments need a research tool for the same reason. Without one, every cite is drawn from training data, not a current database, and the plugins flag citations as unverified with the marker `[verify]`.

| | Claude Cowork | Claude Code |
|---|---|---|
| What the user does | Opens Settings → Connectors and adds CourtListener | Authorizes the research MCP when prompted |
| Where it is configured | In the connector settings | Already listed in the plugin's config |

In Claude Code, the authorization prompt appears the first time a skill needs the tool.